`docker compose logs tunnel-client` replaces the `doctor` diagnostic command when the tunnel client container of a Claude Enterprise MCP tunnel isn't running on Docker Compose. Take the error it prints and look it up among the tunnel client errors. Helm has its own substitute: when a pod isn't Ready and its status isn't `Running`, treat the case as a rollout that doesn't finish and apply the fix for that status.